**Why the SDK browser toolset needs safeguards**

The browser toolset, a beta class in Anthropic's Python and TypeScript SDKs, connects Claude to a web browser through a driver, the code that operates the browser. A supported model such as `claude-opus-5-6` chooses its next action based on the pages it reads, so page content has influence over the agent. A page, or text that someone injected into it, can make three kinds of attempt: reaching internal services, pulling files off the host, and triggering actions that have real effects. Safeguards should be in place before the driver runs against anything other than a throwaway browser.